**`jti_reused`**

`jti_reused` is the deny reason that the Claude Console's authentication history shows when a Workload Identity Federation assertion is replayed. The assertion is the JWT that a workload sends to `POST /v1/oauth/token`, and one that carries a `jti` claim can be exchanged a single time. The second exchange of the same JWT fails. Typical causes are a retry loop and a refresh that rereads a token that has not rotated. Minting a fresh assertion for every exchange resolves it.